Staff at a hospital foundation keep asking Devin whether Claude can build their fundraising decks and event visuals. Devin is an owner of the foundation's Claude organization, which runs the HIPAA-ready configuration, and he assumed these tools were off limits.

They can be enabled. In an organization with the HIPAA-ready configuration, an owner can turn on five artifact types: Claude Docs, Slides, Design, Dashboards, and Motion. Devin goes to Organization settings > Artifacts, accepts the terms, and turns on the types his staff want, such as Slides and Design.

Turning them on doesn't extend the organization's agreement to them. None of these five artifact types is covered under its BAA (Business Associate Agreement), so PHI (protected health information) has to stay out of anything made with them. Devin tells staff this when he announces the change.